The `anthropic-workspace-id` response header tells a Claude API caller which workspace the request's credential resolved to. Its value is a workspace ID:

```
anthropic-workspace-id: wrkspc_01AbCdEfGhJkLmNpQrStUvWx
```

The header is present even when that workspace is the organization's default workspace. A companion response header, `anthropic-organization-id`, gives the ID of the organization that the credential belongs to.